The trust team at a company that supplies Claude-powered writing helpers to online forums wants to look into cases where the helper may have been misused. It asks engineering what will be readable in the company's own bucket.

With Enterprise Frontier Safeguards (EFS), in beta (Preview) on Claude models on Google Cloud (Google managed), one line in the `anthropic_cms` Terraform module in `main.tf` has to stay:

```hcl
contents = "records_transcripts_cases"
```

Keeping it lets the platform, the company serving Claude to its own customers, review possible misuse. The Cloud Storage bucket then holds three kinds of content: records, which are encrypted copies of prompts and responses; Safety Cases; and readable text copies of the prompts and responses that were flagged. The readable copies cover flagged traffic, while the records are encrypted.